`/claude-api build-eval` builds an eval for a Claude API project that is fuller than the minimal recipe included in the `/claude-api cost-optimize` workflow. It matters to cost work because tradeoff levers, such as lower effort or a different model, remain proposals until an eval can check their effect on quality. A cost report whose next step is an eval prerequisite names this command.